A training coordinator on a Team plan has two things from Claude open for an onboarding session: a short animation with a typo in its on-screen text, and a dashboard whose title names the wrong quarter. He wants to correct both himself without asking Claude.

Both are Claude artifacts, work that Claude keeps open beside the chat, and each has its own way to edit text by hand. In the animation, he opens Tweaks and retypes the on-screen text. Tweaks saves as he goes. In the dashboard, he turns on editing, retypes the title or a caption, and then saves.

Hand editing in a dashboard covers titles and captions. To change its charts and numbers, he asks Claude in the conversation or leaves a comment with Send to Claude checked.